**Bearer header for an administrator-added connector**

The bearer header is a value that an administrator of Claude for Government enters on the Config page for a connector the administrator adds. Claude for Government delivers that header to each user's desktop. This fits how such connectors operate in Claude Desktop, since they call their endpoints directly from the user's device, outside the sandbox virtual machine.